**Q: I grepped my TypeScript MCP server and found session IDs, but only in transport code I copied from boilerplate. How much migration work is that, and is it common?**

It is light work. SEP-2567 (created 2026-03-11), which removes sessions from the Model Context Protocol, cites an automated survey of a random sample of 1000 open source MCP server repos, classified by per-repo LLM analysis, and two of its categories match this situation. In 3.5% of repos the session appeared as `Map<sessionId, Transport>` routing, which is TS SDK boilerplate, and a sessionless SDK transport removes it. In 2.8% it appeared only in transport setup, as a `sessionIdGenerator` whose value was never read, and the migration is to delete one constructor option. The proposal does not count either category as using the session ID for application semantics.